A restriction or ban from Anthropic can land on a single end customer of your platform when Anthropic is able to tell that customer's requests apart. Picture three customers whose traffic all passes through your Claude API integration, alongside requests you make for yourself. What keeps those streams distinguishable is an ID that you send with every request made on a given customer's behalf. The Claude Platform feature that supplies the ID is the user profile.